**Host-only entries in the plugin server lists**

An entry in `allowedPluginMcpServers` or `deniedPluginMcpServers` that has no path covers the whole host. These two lists in Claude Desktop on 3P (third-party) control which remote MCP servers from plugins a session connects to. The rule matters on a gateway that many MCP servers share, because a pathless entry applies to all of the servers on that host. For such a gateway, enter each server's whole address.